**Naming a Claude Code session automatically**

A user who would rather not invent a session name can have Claude Code generate one from the conversation context. This has been possible since version 2.1.41 by running the naming command with no arguments. A later release, 2.1.47, made the same command change the terminal tab's title as its default behavior. The command in both cases is `/rename`.